**I assumed Claude Academy's "AI Fluency for small businesses" was only for owners. I handle back-office work, so is it pointless for me?**

Not at all, because back-office management is one of the roles the course names in its audience. "AI Fluency for small businesses" is meant for small business staff working in customer interactions, back-office management, supply chain operations, or leadership. It explores how the 4D Framework (Delegation, Description, Discernment, and Diligence, four competencies for collaborating with AI) applies to common small business tasks. The course also considers the wider question of what it means to implement AI across a small business.